Listing several tools for a Claude Code slash command can be done either inline or line by line. The inline form is a comma-separated string such as `Read, Write, Edit`, and a lone tool such as `Read` is also a valid string. The line-by-line form is a YAML array, shown below with a git-only Bash entry. All three forms are accepted by the `allowed-tools` frontmatter field, which takes a string or an array of strings.

```yaml
allowed-tools:
  - Read
  - Write
  - Bash(git:*)
```